A legal operations specialist understands that his new Claude capability needs a summary that says when it applies, but he wants a finished model to imitate.

Anthropic's skill-creator skill, in the financial-services repository, offers one. It is an example `description`, the SKILL.md frontmatter field that serves as a skill's primary triggering mechanism, written for a `docx` skill:

"Comprehensive document creation, editing, and analysis with support for tracked changes, comments, formatting preservation, and text extraction. Use when Claude needs to work with professional documents (.docx files) for: (1) Creating new documents, (2) Modifying or editing content, (3) Working with tracked changes, (4) Adding comments, or any other document tasks"

The first sentence states what the skill does, and the "Use when" clause then lists numbered triggers. He can follow the same order, since the guide asks every description to cover both the function and the contexts for use.